A graduate student named Ilse uses Claude Code to write analysis scripts for her ecology thesis. Her sessions run long and wander, and she wonders what happens to all that conversation when a memory tool saves it. Which steps does it go through first?

With the Remember plugin for Claude Code, the answer is a memory pipeline that works in layers. In the first layer, sessions are extracted and filtered. In the next, Claude Haiku summarizes what remains and the summaries go into daily buffers, the per-day holding place for session summaries. So Ilse's long afternoon of scripting passes through extraction and filtering before Haiku condenses it. Later layers, hourly compression and daily consolidation, then work on those entries, and relevant memory is injected into Claude's context when she starts her next session.